**I couldn't find a POST for adding polls or interpreters to a Zoom Events session. Is PUT really the call for creating them as well as changing them?**

That's correct. In the Zoom Events API, a session's interpreters and its polls each have a GET that lists them and a PUT described as "Create or update":

```
GET /zoom_events/events/{eventId}/sessions/{sessionId}/interpreters
PUT /zoom_events/events/{eventId}/sessions/{sessionId}/interpreters
GET /zoom_events/events/{eventId}/sessions/{sessionId}/polls
PUT /zoom_events/events/{eventId}/sessions/{sessionId}/polls
```

For interpreters, the operation IDs are `getSessionInterpreterList` for the GET and `updateSessionInterpreters` for the PUT. Polls use `getSessionPolls` to list and `updateSessionPolls` to create or update. All four operations fall under the Sessions tag, relative to the base URL `https://api.zoom.us/v2`.